# Changing a doc, deck, or design made with Claude

Suppose you want to fix the wording in a text box on a Claude Slides deck, or change a paragraph in a Claude Docs document. Both are edits to an artifact, and editing an artifact is done in one of two places. Open it in Claude Desktop, or use Claude on the web. The same two options apply to a design from Claude Design.